Someone who wants to audit a Google Analytics 4 (GA4) property while working in Claude can find a plugin for that purpose in the Claude plugin marketplace. The listing opens with the line "Audit Google Analytics 4 in Claude." That plugin comes from Markifact and appears under the name GA4 Audit by Markifact.